A startup's operations lead, Yuki, copies her Console organization's spending ceiling into a config file by hand so that a Python budget report can show it. She also filters the report to one workspace with her own loop.

Spend limits in the Anthropic Python SDK can replace both workarounds. Version 1.15.0 (2026-10-15) began returning a Console organization's usage-tier spend cap as a spend limit. That entry is read-only, so her script can display it but cannot change it. Version 2.0.0 (2026-10-21) added a `workspace_id` filter and the `usage_tier` scope type to the method that lists spend limits. Yuki needs 2.0.0 or later for the filter and scope type, and she should test the upgrade, since 2.0.0 also carried a breaking change: support for API version 2026-10-21.